An analyst at a seed cooperative works in a Python notebook and wants a quick printout of who has used how much of their Claude allowance, without assembling HTTP calls by hand.

If the cooperative is a Claude Enterprise organization, the Spend Limits API in the Python SDK does it. The method below lists the rows of `GET /v1/organizations/spend_limits/effective`, which give each member's effective spend limit, the one that actually applies to them. The example reads an Enterprise Admin API key with `read:spend_limits` from `ANTHROPIC_API_KEY`.

```python
client = anthropic.Anthropic()

effective_limits = client.beta.organization.spend_limits.effective.list(limit=20)

for effective_limit in effective_limits:
    scope = effective_limit.scope
    if scope.type == "user":
        amount = effective_limit.amount or "unlimited"
        print(f"{scope.user_id}: {effective_limit.period_to_date_spend} of {amount}")
```

A null `amount` on these rows means unlimited, hence the fallback text. The SDK fetches further pages during the loop, so `limit=20` is the page size, not the total. Printed values are in minor units, cents for USD.